**Questions and answers: preparing for a first board meeting with the value-creation-plan skill**

*Which skill fits board preparation after a private equity acquisition?*
The `value-creation-plan` skill, found in the private-equity vertical plugin of Anthropic's GitHub repository anthropics/financial-services, names a board-ready value creation roadmap as one of its three uses. The other two are planning post-close execution and preparing operating partner materials.

*What does it structure?*
It organizes a post-acquisition plan in which revenue, cost and operational levers are mapped to an EBITDA bridge, meaning the walk from current to target EBITDA. The plan also carries 100-day priorities, KPI targets and accountability frameworks.

*Which wording brings it into play?*
Its triggers are "EBITDA bridge", "operating plan", "post-close plan", "100-day plan", "value creation levers" and "value creation plan".

*When does the first board meeting fall?*
The skill places it in Days 61-100 after close, the phase titled "Execute & Measure", and describes it as a meeting with operating metrics. During those days the quick-win initiatives show first results, every value creation lever receives a progress report, and the plan is adjusted to reflect early learnings.

*Which metrics track value creation, and who answers for them?*
The KPI dashboard template shows a current value and a Year 1 target for each KPI, plus these assignments:

| KPI | Owner | Reporting frequency |
|---|---|---|
| Revenue | CEO | Monthly |
| EBITDA | CFO | Monthly |
| EBITDA margin | CFO | Monthly |
| New customer wins | CRO | Weekly |
| Net retention | CRO | Monthly |
| Employee turnover | CHRO | Monthly |
| Cash conversion | CFO | Monthly |